A request with `MaxTokens` of 1024 leaves no valid thinking budget on a Claude model older than Opus 4.6 and Sonnet 4.6. Those older models reason internally within a fixed number of tokens, and the Claude API requires that number to be 1024 or more while staying under `MaxTokens`. Raising `MaxTokens` to 8000 makes room for a budget such as 2048. Go programs pass the number through the Anthropic Go SDK's `anthropic.ThinkingConfigParamOfEnabled(N)`:

```go
MaxTokens: 8000,
Thinking:  anthropic.ThinkingConfigParamOfEnabled(2048),
```